**Q: Our cloud admin asked me exactly what access my app's identity needs before it can send prompts to Claude through Agent Platform. She wants a permission name as well as a role. What do I tell her?**

**A:** Give her `aiplatform.endpoints.predict`. Whichever identity makes calls to Claude Models on Google Cloud (Google managed), the offering that Google operates within Agent Platform, must hold an IAM role containing that permission.

If she wants a role to grant, Agent Platform User includes it, and its identifier is `roles/aiplatform.user`. That role is one example: the requirement is the permission, so another role that includes `aiplatform.endpoints.predict` also meets it. Make sure the grant goes to the identity whose credentials the app actually uses. Google Cloud's "Enable partner models" page has the details.